A legal-research startup has several prompts and several Claude models in production. Users report occasional declined requests, and the team's dashboard shows only a total count, which does not reveal where the trouble starts.

Two fields in the Claude API response answer that. For every refusal, meaning a response whose `stop_reason` is `refusal`, the team logs `stop_details.category` and `model`. Over time the log shows which prompts and which models produce refusals.

The spelling of the category field depends on the SDK language:

| Language | Category field |
|---|---|
| Java | `stopDetails.category` |
| PHP | `stopDetails.category` |
| C# | `StopDetails.Category` |
| Go | `StopDetails.Category` |

The startup's Go service therefore records `StopDetails.Category`, while its PHP admin tool records `stopDetails.category`. A refusal that maps to no named category has `null` there.